An engineering lead, Dmitri, is writing a parser for Claude Tag settings and wants to know how much a code channel takes over from the channel it was started from. He had assumed everything carries across, including the model.

Only two settings do. In the Claude API's beta Claude Tag objects, such as those from List Slack Workspaces, `sources` records the level that each value comes from. A source with `type: "slack_parent_channel"` means the value comes from the channel that the code channel was started from. Its `slack_channel_id` is that parent's identifier and starts with `slch_`. A parent channel contributes `instructions` and `environment_id` only, so Dmitri's parser should not expect the parent to explain `model`, `enabled`, `guest_policy` or `reply_mode`.